A seasonal contest feature on a gardening-advice site has ended, and its credential for calling Claude is still live under the label "temp." The developer wants it switched off and relabeled so that teammates can tell later what it was for.

One call in the Claude Platform Admin API does both. In Python, `api_keys.update` takes the key's ID (`apikey_...`), and then `status="inactive"` deactivates the key and `name` renames it:

```python
client.beta.organization.api_keys.update("apikey_...", status="inactive", name="New Key Name")
```

She swaps `"New Key Name"` for something descriptive, such as the contest's title. The `client.beta.organization` accessor is in SDK releases from August 26, 2026 on, and TypeScript spells the sub-resource `apiKeys`. An Admin API key (`sk-ant-admin...`) set in `ANTHROPIC_API_KEY` or an `org:admin` OAuth token authenticates the request.